Reading the same unchanged file twice in Claude Code gives back the file's content on the repeat read, starting with version 2.1.317 (November 3, 2026). That release took out the placeholder that the Read tool had returned in this situation, the stub worded "file unchanged since your last Read".